Architects and engineers who need implementation guidance on AI agent security are directed by Anthropic to Parts III, IV, and V of one of its guides. A security leader or chief information security officer (CISO) who needs the threat landscape and compliance context will find them earlier, in Parts I and II. This split by audience is how Anthropic describes the organization of "Zero Trust for AI agents."